Late at night, groups booking rooms at a karaoke bar treat its Claude support chatbot as a party game. They try trick after trick to get it to write something crude that they can pass around. Currently the app forwards whatever is typed straight to the Claude API.

These attempts are jailbreaks: users exploiting model vulnerabilities in order to generate inappropriate content. Anthropic's customer support agent guide lists jailbreak mitigation among its input and output guardrails and names two methods as examples, harmlessness screens and input validation. The developer adds both to the chat application so that such users are prevented from steering the bot into inappropriate output. The guide presents these methods as extra strengthening for a deployed chatbot, since preventing misuse is especially important in customer service.